"My script sees the first batch of storage entries and nothing after it," a junior developer told her team lead. She had been about to try counting upward with `page=2` and `page=3`.

List External Storage, the beta Claude API endpoint `GET /v1/organizations/external_storage`, paginates with an opaque cursor: a string that the API issues and the caller hands back unchanged. Every response includes a `next_page` field. To fetch the following page, she passes that value as the `page` query parameter:

```bash
curl "https://api.anthropic.com/v1/organizations/external_storage?page=$NEXT_PAGE" \
    -H 'anthropic-version: 2026-10-21' \
    -H 'anthropic-beta: efs-2026-10-01' \
    -H "Authorization: Bearer $ANTHROPIC_API_KEY"
```

Here `NEXT_PAGE` holds the `next_page` string from the previous response. Her loop should stop when `next_page` is null, which signals that no more results remain.